Picture a developer who has picked a model, written a system prompt and chosen tools through a visual form, and now wants the matching API request. It is already on screen, ready to be copied into code. The display of the equivalent request during configuration is a feature of the Claude Console agent builder, the beta visual interface for Claude Managed Agents.